**Worth replacing a working "quote your evidence" prompt?**

*Our prompt already makes Claude print supporting quotes, and it mostly works. What would we gain by moving to the Claude API's citations feature?*

Three things. The first is possible cost savings: `cited_text`, the field that carries the quoted passage, does not count toward output tokens, so you might pay less when your prompt has Claude write out direct quotes. Enabling citations does raise input tokens slightly.

The second is reliability. The API parses the citations and extracts `cited_text` directly, so each citation is guaranteed to be a valid pointer into the documents you provided.

The third is quality. In Anthropic's evaluations, the feature is significantly more likely to cite the most relevant quotes than purely prompt-based approaches.